**Q: Turned off "Email updates from Anthropic" for our Claude Enterprise org. People still get emails when a colleague shares a project. Broken?**

It's working as intended. Those messages are product notifications, which are separate from Anthropic email updates and are not stopped by this setting. Product notifications include invitations to join your organization, a colleague sharing a project, comments on an artifact, seat updates, and answers to requests a member made.

The switch you turned off covers emails that help members get more from Claude, such as new features, tips, and occasional offers. If your organization wants to ask about turning off some product notifications, contact the support team.